Priya builds dashboards in TypeScript and wants Claude for Desktop to pull live weather forecasts, so she can stop pasting them into chats. Her laptop has an old Node.js install, and she isn't sure it will do.

The fit is a Model Context Protocol (MCP) server, a program that exposes tools (functions the model can call with user approval) to a host such as Claude for Desktop. The TypeScript track of the "Build an MCP server" quickstart builds a weather server like this. It requires Node.js 24 or higher and the TypeScript MCP SDK 2.0.0 or higher, and it expects that she already knows TypeScript and LLMs like Claude.

She checks her installation first:

```bash
node --version
npm --version
```

If Node.js is missing or reports a version below 24, she can download Node.js and npm from nodejs.org.